# Change request: move an Amazon EKS install of self-hosted Claude Managed Agents to `runc`

**Summary.** The nodes planned for sandboxes can run neither gVisor nor Kata, so sandboxes move to `runc`, the standard container runtime. Approvers should note that agents' commands will share the node's kernel.

**Sequence.** The steps run in this order:

1. Label and taint the sandbox nodes.
2. Apply the `runc` RuntimeClass, the Kubernetes object that selects the runtime and nodes for sandbox pods.
3. Add the block below to `cma-values.yaml`, the sandbox values file.
4. Upgrade the sandbox chart.

```yaml
runtimeClass:
  name: runc
  create: false
```

On Amazon EKS, `create: false` prevents the chart from making its own class.

```bash
helm upgrade cma kubernetes/chart --namespace cma -f cma-values.yaml --wait
```

Run the upgrade from the top directory of the archive for the server's release. It updates the Helm release `cma` in the namespace `cma`. A first install differs in two ways: it follows the stack install only until `cma-values.yaml` is saved, stopping before the last `helm install`, and in step 4 it replaces `upgrade` with `install`.

**Timing constraint.** This is an existing EKS install, so step 4 removes the `gvisor` class. Schedule it for after the team has finished with the sessions that use that class.

**Later return to a sandboxed runtime.** Moving to gVisor or Kata afterwards does not move the sessions that ran under `runc`; they continue under `runc`. Archiving ends them, and it also deletes their `/workspace` volumes. Session owners copy out the files they need before anyone archives.